**`claude_args` in Claude Code GitHub Actions**

`claude_args` is an optional input of the `anthropics/claude-code-action` step, the GitHub Action that runs Claude Code inside a repository's workflows. It accepts any Claude Code CLI argument. You set it as a key under the step's `with:` block and write the arguments as one string, which the action passes to Claude Code. Commonly used arguments include `--max-turns`, `--model`, `--mcp-config`, `--allowedTools` and `--debug`.

```yaml
- uses: anthropics/claude-code-action@v1
  with:
    claude_args: "--max-turns 5"
```